**A pause request that arrives with company**

Musicians using a mastering assistant notice that a simple "list my tracks" answer sometimes takes as long as the audio processing. The logs show one Claude response containing both a pause request and the track lookup, and the loop slept on the pause first.

In a Claude Messages API loop for async tools, `wait` is the tool that Claude calls to pause for background work, and holding it means leaving it unanswered for a while. When `wait` shares a response with any other tool, the loop answers all the calls immediately. A hold would delay the other tool's first result. Anthropic's Python sample for `claude-opus-5-6` allows a hold only when every call is a wait:

```python
calls = [block for block in response.content if block.type == "tool_use"]
limit = 0
if all(call.name == "wait" for call in calls):
    limit = MAX_WAIT_SECONDS  # the wait tool's max_wait_seconds
```

A mixed response leaves the hold's `limit` at 0 seconds.